**Get and Update Compliance Settings (Claude Platform Organization API)**

Get Compliance Settings and Update Compliance Settings are two Claude Platform Organization API endpoints that share one path and differ only by HTTP method. The first retrieves your organization's Compliance Settings, and the second updates them:

```
GET /v1/organizations/compliance_settings
POST /v1/organizations/compliance_settings
```

Neither path includes an identifier, and the method used for the update is `POST`.